# Worked example: removing Claude for iOS while holding a paid subscription

Priya has Claude for iOS on her iPhone and an active paid Claude subscription. She wants to take the app off her phone and also end the subscription. These are two separate tasks.

**Task 1: uninstall the app.** Priya finds the Claude app on her home screen and holds down on it until the menu options appear. She selects "Remove App". A second set of options follows, and from it she selects "Delete App". Claude for iOS is now uninstalled from the device.

**What has not changed.** Her paid Claude subscription is still active. Uninstalling Claude for iOS does not automatically cancel a paid subscription, so the steps above removed only the app.

**Task 2: cancel the subscription.** Priya opens the Claude Help Center article "How do I cancel my paid Claude subscription?" at https://support.claude.com/en/articles/8325617-how-do-i-cancel-my-paid-claude-subscription and follows its instructions. This is the step that ends the subscription.

**A variation.** Suppose Priya had wanted to remove the app but keep her paid subscription. Task 1 alone would be enough, because deleting the app does not cancel the subscription. If she later wanted Claude for iOS on the phone again, she could reach its App Store listing directly at https://apps.apple.com/us/app/claude/id6473753684, without searching the App Store.